The example output of `data-context-extractor`, a skill in the `data` plugin of anthropics/knowledge-work-plugins, has a main `SKILL.md` and a set of reference files, one per business domain. For the fictional ShopCo these are `references/orders.md`, `references/customers.md` and `references/products.md`. A table headed Knowledge Base Navigation in `SKILL.md` ties them together through three columns: Domain, Reference File and Use For. The Orders row, for instance, points to `references/orders.md` for order tables and for GMV/NMV (gross and net merchandise value) calculations.